**Q: Surely a two-week approval process for production patches makes us safer?**

Anthropic argues the opposite. Its post "Preparing your security program for AI-accelerated offense" says a two-week change-approval cycle for production patches is itself a security risk, and it notes that exploits can appear within hours of a patch. The same concern applies to emergency containment actions, such as taking a service offline, rotating a credential or blocking a network path. The post's advice is to establish emergency change procedures in advance, deciding ahead of time who can authorize these actions and how fast.